**Verification failed moments after granting access on Azure**

If you assigned the role and immediately verified your customer-managed encryption key (CMEK) with Anthropic, timing alone may explain the failure. Give it a few minutes and repeat the check, because a new role assignment isn't always in effect right away. Waiting won't help if Anthropic is shut out at the network level. For that cause, compare your Azure Key Vault's network rules with the vault settings that Anthropic requires.